"Don't Cache Too Early" is the first practical rule in the Zoom plugin's Windows Meeting SDK hierarchy guide, part of Anthropic's knowledge-work-plugins repository. Controllers, the per-feature singletons obtained from the meeting service, come back as `nullptr` when the client is not in a meeting. A controller stored before `Join` might therefore be null. The right order is to join, wait for the `MEETING_STATUS_INMEETING` callback, fetch the controller and check it.

```cpp
meetingService->Join(joinParam);
// ... wait for MEETING_STATUS_INMEETING callback ...
IMeetingAudioController* audioCtrl = meetingService->GetMeetingAudioController();
if (audioCtrl) {
    audioCtrl->MuteAudio(0, true);
}
```